Fictional data backs each sample business that a developer can run to see commerce agents on Claude from both sides. The operator's side is a merchant portal, and the shopper's side is a customer storefront, with both present in every sample. The industries covered are entertainment, telecom, travel, and retail, which are the four vertical examples in the open-source blueprint called Claude for commerce.